# Pairing Session Notes: Why the Client Waits for Its Own Echo

Two engineers were extending a Rust client for Claude Managed Agents, a beta API reached through `client.beta()`. The agent had a custom tool, meaning a tool that the client itself executes.

**Junior:** I have the stream open. Do I need a second object to answer tool calls?

**Senior:** No. The value from `client.beta().sessions().events()` has `stream(&session.id)` for reading and `send` for writing. I wrap the send in a closure, because the builder wants the session ID and a list of events each time.

```rust
let events = client.beta().sessions().events();
let send = |event: BetaManagedAgentsEventParams| {
    events.send(EventSendParams::builder().session_id(&session.id).events([event]).build())
};
```

**Junior:** The call arrived with `evaluated_permission` set to `Ask`, and the operator said yes. I send `user_tool_confirmation` with the call's ID, then run the tool?

**Senior:** Send it, but hold the run. Store the call with `approved.insert(call.id.clone(), call)` and go back to reading. The server echoes your answer as a `UserToolConfirmation` event.

**Junior:** How do I match the echo to the call?

**Senior:** By `echo.tool_use_id`. Remove that key from the map, and execute only when two things hold: the map had an entry, and `echo.result` is `BetaManagedAgentsUserToolConfirmationResult::Allow`. The output goes back as a `String` through `user_custom_tool_result(&call.id, output)`.

**Junior:** What about the calls that aren't `Ask`?

**Senior:** An `Allow` call runs straight away and gets its result sent. A `Deny` call gets nothing from us, because the server answers it.

**Junior:** I saw an idle event during the pause. Should the loop have ended?

**Senior:** Not if `stop_reason.kind()` was `"requires_action"`. On that reason you keep reading.